A desktop backend that handles only some actions can still drive the Anthropic Python SDK's beta computer toolset, since a tool with no override goes to the API as `enabled: false` (unless the driver overrides `execute`, which marks all tools as served). The keyboard tools are `key`, `hold_key` and `type`. For the mouse there are `cursor_position`, `mouse_move`, `left_mouse_down`, `left_mouse_up`, `left_click`, `left_click_drag`, `right_click`, `middle_click`, `double_click`, `triple_click` and `scroll`. The rest are `wait`, `screenshot` and `zoom`. Each is a method you can override in a subclass of `BetaAbstractComputerToolset20260801`.